**`scripts/run_demo.py entertainment` in anthropics/commerce-agents**

`python scripts/run_demo.py entertainment` starts the entertainment demo, ACME Tickets, in the GitHub repository anthropics/commerce-agents. With no flag it runs the API on port 8003 and the storefront on port 3003. The `--merchant` flag runs the API with the merchant portal on port 3103 instead, and `--all` runs both web apps over one API.

```bash
python scripts/run_demo.py entertainment               # API :8003 + storefront :3003
python scripts/run_demo.py entertainment --merchant     # API :8003 + portal :3103
python scripts/run_demo.py entertainment --all          # both web apps over one API
```